**What the thinking binding beta header reveals about silent losses**

The Claude API beta header `thinking-binding-controls-2026-08-01` exposes reasoning that disappears without an error on preserved-thinking models such as `claude-haiku-5-5`. Five routes lead to such a loss: the `"drop_block"` setting (which discards invalid thinking), a batch item, a model switch, a move to another account, and code that sends no thinking back. With the header, each of the first four leaves an `input_transformations` entry. The fifth leaves none, so inspect your outgoing requests and confirm that they hold `thinking` blocks.